**Does the model find out when my MCP tool reports an error?**

*Say my MCP server answers "record not found" as a tool error. Is that swallowed somewhere in the worker, or must I forward it by hand?*

The worker passes it along. In Claude Managed Agents (beta), a self-hosted sandbox worker that wraps an MCP server as custom tools receives the agent's `agent.custom_tool_use` event, forwards the call to the server if it's allowed, and posts the response as a `user.custom_tool_result`. When the server reports a tool error, what the worker posts is an error tool result, and the model can react to it.

A server that hangs is a different case. Set a timeout on the MCP client so that the failure comes faster and is clearer.